To get a detailed report with recommendations on a Claude Agent SDK application, a developer can have Claude run comprehensive checks once development is done. The step is triggered by asking Claude to "Verify my Agent SDK application." This is how verification is invoked in the Agent SDK Dev plugin, the development kit on the Claude plugin marketplace for Agent SDK projects in TypeScript and Python.